A developer at a small agency has heard that Anthropic teaches workshops on building products with its coding tool, and she wants to find the materials for one about the team's own workflow. She also wonders whether she could send in a fix if something breaks.

The workshop she is after is "How We Claude Code." It lives in the `how-we-claude-code/` folder of Anthropic's GitHub repository anthropics/cwc-workshops, which collects materials from Anthropic-run Code with Claude workshops. She can read and run what is there, but she should not expect updates or plan a pull request. The folder is labeled a workshop sample, and both it and the repository state that they are not maintained and are not accepting contributions. Its files carry the Apache-2.0 license identifier.